**Q: What is the `/build-zoom-video-sdk-app` skill in the Zoom plugin for Claude, and when does it come into play?**

It is a reference skill for the Zoom Video SDK, shipped in the partner-built Zoom plugin inside Anthropic's knowledge-work-plugins GitHub repository. Its name is `build-zoom-video-sdk-app`, and it is invoked as `/build-zoom-video-sdk-app`. The skill is meant for use after a request has already been routed to a custom-session workflow. The deciding condition is what the user wants to build: the skill applies when the user needs full control over the video experience rather than an actual Zoom meeting.